Someone who wants to know how to gain more responsibility in the Model Context Protocol (MCP) project needs a list of roles, their requirements, their privileges and the path between them. That list runs from Contributor through Member, Maintainer and Core Maintainer, includes the founding role of Lead Maintainer, and adds Community Moderator. It came into force through the Specification Enhancement Proposal numbered SEP-2148, and amending it takes a Process SEP. The project calls it the Contributor Ladder.